Invalidated thinking blocks can be traced to harness code that prunes or rewrites old messages, and on Claude Fable 5.2 the Messages API by default rejects a request containing such blocks. One easy-to-miss cause is history cleanup that strips out a status nudge after its turn has passed, or that swaps in improved phrasing. Either action alters an earlier turn. For that reason, turn-scoped progress reminders (beta system messages with `clear_at: "next_user_message"`) are left exactly as they were sent in `messages` for all later requests.